The string length keywords `minLength` and `maxLength` belong to a small group that the Claude API accepts in a structured outputs schema without enforcing. Structured outputs are the feature that takes a JSON schema for Claude's JSON outputs or for strict tool inputs. Unsupported features such as `oneOf` or `minimum` return a 400 error with details, but this schema raises no error and sets no real limit:

```json
{ "type": "string", "maxLength": 60 }
```

Your own code has to check the length of the returned string. Some schema rules and limits differ on Claude 5.5 and earlier models.